**We already have a flyer and brand guidelines for our event. How do I get the fillable PDF form from Claude to look like it belongs with them?**

Upload them. When you create an interactive PDF form with Claude, your brand materials and style preferences are the required context for the task. A branding guidelines PDF and an event flyer PDF are both good examples of what to attach.

With reference files or examples to work from, Claude can match your colors, text or layout. The finished form then feels cohesive with the rest of your event materials. Add the files along with your description of the form, which should cover the information to collect, who will fill it out, and the fields it needs.